**Advisor: a setting of its own**

An advisor in Claude Managed Agents (beta) is a model that the session's primary thread, the session-level event stream of the agent being run, can consult mid-turn. It is enabled directly in the `multiagent` block:

```json
{
  "multiagent": {
    "type": "multiagent_20261001",
    "advisor": { "type": "enabled", "model": "<model id>" }
  }
}
```

It has no entry in `subagents.predefined_agents`. Only the primary thread can consult it, consultations are billed at the advisor model's rates, and advisor models are not available on Amazon Bedrock.